**Where Claude for M365 prompts and tool calls appear in telemetry**

Prompt content and tool inputs and outputs are kept out of the traces and logs that Claude for M365 sends to Anthropic, because an allowlist filter drops every unlisted field. One telemetry path bypasses that filter on purpose and delivers this content. It is the path to a custom OpenTelemetry collector configured in any of four places: the add-in's manifest, Entra ID claims, a bootstrap endpoint, or the claude.ai admin console.